**Q: We run long-horizon agents on Claude Fable 5.2 and want a second model giving it guidance mid-task. Can Claude Opus 5.6 fill that role?**

No. The feature you're describing is the Claude API's advisor tool (beta), where the executor model running the task consults an advisor model. Claude Fable 5.2 (`claude-fable-5-2`) and Claude Mythos 5.2 (`claude-mythos-5-2`) are built for demanding reasoning and long-horizon agentic work, and as executors they have the shortest advisor list: `claude-mythos-5-2` and `claude-fable-5-2`.

So Fable 5.2 can be advised by itself or by Mythos 5.2, and Mythos 5.2 has those same two choices. Naming `claude-opus-5-6`, or even `claude-fable-5-1`, as the advisor returns a `400 invalid_request_error`.